**Recovering from the `possibly low memory` note**

The `possibly low memory` note on a row in Claude Code agent view (research preview) marks a background session whose process exited silently during startup while the host was low on memory. Recovery starts with freeing up memory on the host. After that, press `Enter` on the row, and press it a second time if the footer asks. The supervisor, the process that runs background sessions, then starts a new process for the session.